Links to product safety sheets worked fine while a paint retailer's chatbot ran on the Claude API. Now the company is weighing a move to a cloud provider, and the developer wonders whether passing links will survive.

That depends on the destination. Three platforms accept PDFs for Claude solely as base64 sources, meaning the file's bytes are encoded into the request: Amazon Bedrock, Amazon Bedrock (bedrock-runtime), and Claude Models on Google Cloud (Google managed). Moving to any of them means downloading each sheet and sending a `document` block like this Python one:

```python
{
    "type": "document",
    "source": {
        "type": "base64",
        "media_type": "application/pdf",
        "data": pdf_data,
    },
}
```

Here `pdf_data` is the base64-encoded file as a string. Microsoft Foundry carries a different condition: pointing to an uploaded PDF by its Files API `file_id` needs a Hosted on Anthropic deployment.